**Suppose the formulas all calculate cleanly but the LBO results are nonsense. Does Claude's skill look for that at all?**

It does. The verification checklist in the lbo-model skill, from the model-builder plugin in Anthropic's financial-services repository, closes with logical sanity checks that look at the numbers themselves. Claude is to confirm that figures are of a reasonable order of magnitude and that trends make sense, with growth, decline or stabilization as expected.

It also looks for obviously wrong values, such as a negative where a positive belongs or an impossible percentage. The last item is that key outputs fall within reasonable ranges for the type of analysis.